A data engineer sends Mei-Ling a failed session that says `couldn't find remote ref`, plus a link proving the branch is on the git host. Mei-Ling wrote the custom script that clones repositories on their machines, so she looks there.

Her script is a `checkout` hook on a runner for Claude Code self-hosted environments (public beta on Team and Enterprise plans). A runner executes cloud sessions inside the company network, and the hook runs in place of the runner's own clone. When the branch exists and the runner has such a hook, a git command in the hook can print `couldn't find remote ref` to stderr before the hook exits non-zero. Mei-Ling finds that command and corrects the ref it asks for or the remote it fetches from. The runner passes the hook the revision the session asked for as `CLAUDE_RUNNER_REPO_REF`, so she compares the command's ref with that value.